**Is there something in the Claude Marketplace for working with GitBook docs?**

Yes. The Claude Marketplace lists a plugin called GitBook, at claude.com/marketplace/plugins/gitbook. Its listing describes it as a "comprehensive skill for GitBook documentation." The scope runs from creating a GitBook site to managing it and authoring its content end-to-end, and the plugin reaches GitBook in three ways: the GitBook MCP, the REST API and Git Sync. Two more areas are covered beyond ordinary documentation sites. One is OpenAPI reference docs, and the other is GitBook integrations.